`unset ANTHROPIC_API_KEY` is a required step before using an `org:admin` token, the short-lived credential for managing a Claude Console organization. As long as the variable has a value, the Claude Platform SDK and the `ant` CLI pick the key and not the token.

```bash
unset ANTHROPIC_API_KEY
ant auth login --profile admin --admin
export ANTHROPIC_AUTH_TOKEN=$(ant auth print-credentials \
  --profile admin --access-token)
```

With the key cleared and the token exported, every call that the SDK or CLI makes from that shell carries the token, regardless of the active profile.